Inside a meeting-minutes product sits a home-made helper that glues a vendor name onto the model string whenever a customer's deployment runs on AWS, Microsoft or Google infrastructure. The developer wrote it by guesswork while adding Claude Fable 5.1.

Most of that helper can go. Five platforms accept the same plain model ID, `claude-fable-5-1`, for Claude Fable 5.1:

- Claude API
- Claude Platform on AWS
- Microsoft Foundry
- Claude Models on Google Cloud (Google managed)
- Claude Models on Google Cloud (Anthropic managed)

A rule of "AWS means prefix" would be wrong, since Claude Platform on AWS is in that list. The exceptions are the two Amazon Bedrock platforms, which take `anthropic.claude-fable-5-1` (Amazon Bedrock) and `global.anthropic.claude-fable-5-1` (Amazon Bedrock, bedrock-runtime). The helper shrinks to one default string plus those two overrides.